**How to limit subagent spawning for Claude Opus 5 in Claude Code and the Claude Agent SDK**

A subagent is an additional agent that the main model launches to handle part of a job. Claude Opus 5 hands work to subagents more readily than prior models. That pays off when the tracks of work are large and truly independent, but on small tasks it multiplies both cost and time. A harness with subagent support should either explain which situations justify delegation or put fixed caps on how many agents can be launched.

1. **Update first.** Older Claude Code versions do not include the caps, so upgrade Claude Code, along with any SDK version you have pinned, before you point the harness at Claude Opus 5.
2. **Set the deterministic caps.** Two are environment variables: `CLAUDE_CODE_MAX_SUBAGENT_SPAWN_DEPTH` and `CLAUDE_CODE_MAX_CONCURRENT_SUBAGENTS`. The third is the Claude Agent SDK option `max_budget_usd`, spelled `maxBudgetUsd` in TypeScript.
3. **Check which system prompt you use.** On Claude Opus 5, Claude Code supplies a delegation instruction of its own only under the `claude_code` system prompt preset. If your system prompt is custom or omitted, you have to add one.
4. **Add the instruction where needed.** This wording works as a starting point:

```text
Delegate to a subagent only for large tasks that are genuinely independent and parallelizable, such as a wide multi-file investigation. Do not delegate work you can finish yourself in a handful of tool calls, and do not use subagents to verify or double-check your own work. If one subagent can complete the task, use one rather than several, and keep spawn counts low.
```